Every three months, a revenue enablement lead asks Claude Cowork to cluster the quarter's customer call transcripts into themes. Each time she starts over: she supplies the team's list of theme names again, retypes the instructions about how the brief should look, and re-explains what was settled in the previous round.

Since the analysis repeats every quarter, the fitting step is to create a Cowork project from her working folder, the folder on her machine that holds the transcript exports, the prior themes brief and the theme taxonomy. Making the folder into a project keeps three things attached: the taxonomy, the instructions and the memory. When the next quarter's calls are ready, she works from that project and those three are already there.